**Is there a downside to forcing Opus to consult before its first edit?**

*More second opinions can only help, right? Worst case I pay a bit extra.*

Anthropic's testing found a real tradeoff. In the Claude API's advisor tool (beta), an executor model calls a higher-intelligence advisor model mid-task. The checkpoint block for Opus executors is system prompt text built around this rule:

```text
Hard rule: your first write_file, edit_file, or state-changing bash call on a task must be preceded by an advisor call in the same or an earlier turn.
```

A close variant of the block lifted pass rates by roughly 7 to 10 percentage points on tasks where Opus had been under-calling. It also caused Opus to over-call on tasks whose first action needs no planning. On a mixed workload the net effect came out roughly flat, which is why the block belongs only where you have seen Opus skip useful consults.